# Agent Skills: Definition and Design

Agent Skills, which Anthropic often calls simply Skills, are folders of instructions, scripts, and resources that Claude can load when a task needs them. A skill makes Claude better at a specialized job, such as working with Excel or following an organization's brand guidelines. Claude apps were already using Skills to produce files like spreadsheets and presentations before Anthropic introduced the feature publicly. The launch opened the format to users, who could then build their own skills and use them in Claude apps, Claude Code, and the API.

## How a skill gets loaded

Claude does not access every skill it has. While working on a task, it scans the available skills for relevant matches and opens one only if it applies. Even then, it loads just the minimal information and files required. Anthropic explains that this keeps Claude fast while still giving it specialized expertise.

## Four properties

Anthropic characterizes Skills with four terms:

- **Composable.** Skills stack together, and Claude works out automatically which ones a task needs and coordinates their use.
- **Portable.** One format serves Claude apps, Claude Code, and the API, so a skill is built once.
- **Efficient.** Only the needed material loads, at the moment it is needed.
- **Powerful.** A skill can contain executable code for tasks where traditional programming is more reliable than token generation.

## Anthropic's analogy

Anthropic suggests thinking of Skills as custom onboarding materials. A user packages expertise into a skill, and Claude becomes a specialist in whatever matters most to that user.